**Mode indicators for the status line**

Whether you are in `INSERT`, `NORMAL`, `VISUAL` or `VISUAL LINE` is something the Claude Code status line can show, provided vim mode is enabled; the script reads it from `vim.mode` in its stdin JSON. Extended thinking being on or off is reported by `thinking.enabled`, and fast mode by `fast_mode`. For a session started with `--agent`, or one with agent settings configured, the agent's name is available as `agent.name`.